**Q: My AWS SSO session expires partway through long Claude Code sessions on Claude Platform on AWS, and then things fail. Can it log back in on its own?**

Yes, through the `awsAuthRefresh` setting, which holds the login command you want Claude Code to run. Put it in a settings file such as `~/.claude/settings.json`:

```json
{
  "awsAuthRefresh": "aws sso login --profile my-profile"
}
```

With this in place, when SSO credentials expire mid-session, Claude Code re-runs the command and retries instead of failing. The command has a second trigger as well: Claude Code runs it at startup whenever it can't validate the AWS credentials you already have. Substitute your own profile name for `my-profile`.